**When an MCP tunnel's setup token is missing or setup fails with it**

Setup for a Claude Enterprise MCP tunnel may have no setup token, or may have failed with the one it was given. You obtain a fresh token first, and on Helm you store it before going further; Docker Compose users skip storage and paste the token at a prompt. Setup runs next, and revocation of the token comes last, after setup has passed. This repair is called running setup with a new token. Research preview tunnels need release 3.0.0 or later to use it.